**How do I work out, on paper, which sites a subagent can reach in Claude Managed Agents?**

Collect three sets of lists. In a multiagent session (beta), the `web_search` and `web_fetch` calls of a roster agent, one the coordinator delegates to, are bound at once by:

1. its own `allowed_domains` and `blocked_domains`,
2. the lists of every agent that called it,
3. the coordinator's current lists.

Intersect the allow-lists and take the union of the block-lists. If the coordinator allows `a.example`, `b.example` and `c.example`, and the subagent allows `b.example`, `c.example` and `d.example` while blocking `c.example`, only `b.example` is reachable. Layering only narrows access, so delegation never widens it. When the allow-lists share nothing, the tool remains but each call fails with `url_not_allowed`.